**I'm new to video work. When my Zoom meeting bot receives a frame, what form is it in, and how do I find out how big it is?**

Frames arrive as I420, a planar YUV 4:2:0 format with separate Y, U and V planes. The meeting-bots guide in the partner-built Zoom plugin for Claude processes them by subclassing `IZoomSDKRendererDelegate` from the Zoom Meeting SDK and overriding `onRawDataFrameReceived(YUVRawDataI420 *data)`. Inside that callback, the dimensions come from `GetStreamWidth()` and `GetStreamHeight()`:

```cpp
class VideoRawDataDelegate : public IZoomSDKRendererDelegate {
public:
    void onRawDataFrameReceived(YUVRawDataI420 *data) override {
        int width = data->GetStreamWidth();
        int height = data->GetStreamHeight();
    }
};
```